**Q: Checking my notes: for project tracking, Enterprise Search includes Atlassian and Asana servers, while Linear is only an alternative. Is that accurate?**

That's accurate. The project tracker category of the Enterprise Search plugin in anthropics/knowledge-work-plugins includes two servers, Atlassian (Jira/Confluence) and Asana. Linear is listed among the other options, and monday.com is the second one named there. In the plugin's files the category appears as `~~project tracker`, a placeholder that stands for whichever tracking tool the user connects. Since the plugin describes its workflows by category instead of by product, a Linear or monday.com MCP server can fill the category as well.